A menu at the top of a Claude Science chat, showing either **Cloud computer** or your computer's name, offers a second way to get code running on your own machine. Request an analysis in the chat, then choose your computer from that menu. Use this route when the Claude desktop app's **Let Claude Science run code on this computer** switch is grayed out or remains missing. When the switch simply doesn't appear, updating the app is the first thing to try.